A conference organizer, Helen, is assembling a panel on developer tooling for the Model Context Protocol (MCP). She wants a speaker who leads the rebuild of the protocol's inspection tool, and she assumes that person works at Anthropic.

The MCP Inspector V2 Working Group (WG) has three WG Leads, each with an ongoing term and each at Maintainer level, and they come from other organizations:

| Name | Organization | GitHub |
| - | - | - |
| Cliff Hall | Futurescale | `@cliffhall` |
| Ola Hungerford | Nordstrom | `@olaservo` |
| Bob Dickinson | TeamSpark.ai | `@BobDickinson` |

Tobin South of Anthropic (`@tobinsouth`) belongs to the group at the Member level and is not one of the WG Leads. For a speaker who leads Inspector V2, Helen should invite Cliff Hall, Ola Hungerford or Bob Dickinson.